The tone and angle of an outreach message can be fitted to its recipient using that person's persona, background and influence signals. Common Room supplies these in a contact's Spark summary, though not every target has one, so the step applies only when it is available. The compose-outreach skill in the partner-built Common Room plugin instructs Claude to read this information from the `sparkSummary` field before choosing hooks and writing drafts.